Account research, customer reply drafts and one-off requests that once waited in line for data teams are the kinds of work Anthropic's business development team has moved to Claude. The account of this comes from John Albert, one of Anthropic's business development reps, in a piece dated August 7, 2026 and listed under Claude Cowork. Its title is "How Anthropic's business development team uses Claude to run inbound and outbound at scale."